The Activity Feed and the current-results endpoint are the two views of claude.ai Security posture that the Compliance API offers once it is enabled. The feed delivers the changes that the page records. It suits ingestion into a security information and event management (SIEM) system, alerts on risky changes, and finding who accepted which risk, when, and until when. The endpoint delivers current results, which suit dashboards, seeing the risks in effect, and verifying stored events.